Turbine readings at a wind farm arrive as one large export, and the analyst has been pasting slices of it into messages so that an agent can compute averages. The agent would do better working on the file itself in its sandbox. With the Files API on self-hosted Claude Managed Agents (in preview), the developer attaches the file as a session resource, and the server copies it into the sandbox under `/mnt/session/uploads`.

That location is read-only: the agent can open the readings but can't edit them in place. A cleaned version or a summary belongs under `/mnt/session/outputs`, from which clients can download it. Copying starts together with the Files API on Docker Compose, while a Kubernetes deployment needs the operator to turn on copying as well.